The matter-workspace skill in the commercial-legal plugin (anthropics/claude-for-legal) leaves two decisions to others. It does not auto-route outputs: it tells the substantive skill, the one doing the legal work, which matter folder is active, and that skill decides where to write and what to put there. It also does not judge whether reading across matters is appropriate. It reads the `Cross-matter context:` flag in the practice-level CLAUDE.md and obeys it.